**What Anthropic's full refresh sample omits**

Anthropic's full refresh sample for Linked billing (Claude Platform OAuth, beta) leaves these parts to you:

- A lock shared by all replicas; the sample's lock doesn't reach other replicas.
- The wait and resend after a `429` or `503` refusal, which it reports as an error.
- Pausing other customers' refreshes on every replica after a lost refresh.
- Secret store access, stubbed in Python:

```python
def load_tokens(connection_id: str) -> ConnectionTokens:
    raise NotImplementedError("Read the tokens from your secret store.")
```

`save_tokens()` is stubbed likewise. TypeScript, Go, Java and PHP use `loadTokens()` and `saveTokens()`; C# uses `LoadTokens()` and `SaveTokens()`.